**What each MCP tunnel container is given and denied**

One container receives an environment variable and the other receives files in the Docker Compose stack for Claude Platform MCP tunnels (research preview). Both run as `65532:65532` under `read_only: true`, `no-new-privileges:true` and `cap_drop: ALL`, from images pinned by SHA-256 digest. The variable is `TUNNEL_TOKEN`, passed to the service built on `cloudflare/cloudflared`. The files arrive as `./config/mcp-proxy.yaml:/etc/mcp-gateway/config.yaml:ro` and `./data:/data:ro`, mounted into the `mcp-proxy` service, whose image is `us-docker.pkg.dev/anthropic-public-registry/images/mcp-proxy`.